Ten models support fallback credit redemption, the Claude Platform beta (header `fallback-credit-2026-07-01`) in which a refusal can return a token for a retry on another model. They are `claude-fable-5-2`, `claude-mythos-5-2`, `claude-fable-5-1`, `claude-mythos-5-1`, `claude-fable-5`, `claude-opus-5-6`, `claude-opus-5-5`, `claude-opus-5`, `claude-sonnet-5-6` and `claude-sonnet-5-5`. Model support is one of several conditions that must hold before a refusal includes a token.